**I keep seeing "thinking off" and "up-front thinking off" for Claude. Two names for one switch?**

They are separate settings aimed at different waits. Turning thinking off removes the thinking tokens, which usually shortens the whole task. Turning off only up-front thinking targets time to first visible output, the delay before the user sees any of the reply, and it helps only where replies would open with a long think. Neither is free. Both can cost quality, and switching thinking off entirely can cost a large share of it. Support also varies: some Claude models accept these settings at some effort levels and others reject them. Decide which wait you're shortening, confirm your model takes the setting, and test on your eval.